For working with drafts of a workflow, Claude has four tools: `create_workflow_draft`, `update_workflow_draft`, `run_workflow_draft` and `publish_workflow_draft`. For workflows themselves there are eight: `create_workflow`, `update_workflow`, `get_workflow`, `list_workflows`, `run_workflow`, `enable_workflow`, `disable_workflow` and `import_zap_to_workflow`. Together they make twelve entries in the tool list of the Zapier connector, the Claude marketplace connector for building automations from chat.